**`forceRemoteSettingsRefresh` and `allowedProviders` for SSH sessions**

`forceRemoteSettingsRefresh` and `allowedProviders` are managed settings keys that together refuse Claude Desktop SSH sessions that don't load your server-managed settings, the organization settings that Claude Code fetches. Set both on each remote machine, in its Claude Code mobile device management (MDM) policy if it has one, or else in its managed settings file:

```json
{
  "forceRemoteSettingsRefresh": true,
  "allowedProviders": ["anthropic"]
}
```

Both keys also apply when someone runs Claude Code in a terminal on that machine. Sessions that use credentials that don't fetch your settings can still start.